A railway operator's on-call engineer wants a runbook entry for rejected requests from the service that pulls claude.ai chat listings. The service calls the Compliance API chat list, `GET /v1/compliance/apps/chats`, which is open to Claude Enterprise organizations, and three parameter mistakes belong in the entry under 400 errors.

First, check where the cursor came from. In an organization-wide query (no `user_ids[]`), a cursor is bound to its sort key, so an `after_id` issued under `order_by=created_at` fails under `order_by=updated_at`, and the reverse. Second, look for `order_by=updated_at` sent alongside `user_ids[]`; user-filtered queries sort only by `created_at`. Third, look for `user_ids[]` combined with any `updated_at.*` bound. That pairing is deprecated and is rejected with a 400 error after September 22, 2026.

When update order is needed for particular people, drop `user_ids[]`, walk the organization-wide list with `order_by=updated_at`, and select their chats from the results.